Tenants of a property-management firm report repairs through a chat assistant that runs on the Claude API. The engineer's test set is full of polite single-issue requests like "The kitchen tap is dripping." Real messages mix three problems, skip punctuation and omit the flat number.

What this test set lacks is a realistic distribution: the cases in an eval should match production traffic. Checking takes little effort. The engineer picks a handful of eval cases, lays them beside real tenant messages and looks for differences.

Where an obvious divergence shows up, it gets named up front, for example: "All cases describe one issue, while many live messages describe several." Anyone who reads the scores can then judge how far the results transfer to the assistant that tenants actually use.